`anthropic`, `anthropic.lib.environments` and `anthropic.lib.tools.agent_toolset` are the three Python SDK modules imported by a self-hosted sandbox worker that serves custom tools (tools your own code runs) in Claude Managed Agents (beta):

```python
from anthropic import AsyncAnthropic, beta_async_tool
from anthropic.lib.environments import EnvironmentWorker
from anthropic.lib.tools.agent_toolset import beta_agent_toolset_20260401
```

The first line supplies the async client and the decorator for the tool function. The second brings in the worker class, and the third provides the built-in toolset that is registered alongside your tool.